Developers checking what a Linux application can do with the Zoom Video SDK will find eight features rated as fully supported. An application can manage sessions, handle raw PCM audio and use a virtual camera or mic. Cloud recording, live streaming and live transcription have the same rating, as do chat and the command channel. The ratings appear in the key features table of `video-sdk/linux`, a skill in the Zoom plugin in the GitHub repository anthropics/knowledge-work-plugins.